**Dropping a tool partway through a long conversation**

Consider a conversation in which a search tool is useful for the first few turns and unnecessary afterward. On Claude Opus 5, Claude Opus 4.8, Claude Mythos 5, and Claude Fable 5, the application can take that tool away between turns, or bring in another, and keep its prompt cache intact. The capability entered beta on July 24, 2026, under the name mid-conversation tool changes. Requests need the beta header `mid-conversation-tool-changes-2026-07-01`.